Claude Code, Anthropic's command-line tool, is installed through npm and started from inside a project, according to the article "Build responsive web layouts" (October 10, 2025). The article gives one command for each step, as preparation for refactoring responsive layouts in an existing codebase. The installation command is:

```bash
npm install -g @anthropic-ai/claude-code
```

The launch command, run in the project, is:

```bash
claude
```